Reading the rate limits of a whole organization from Go means sending GET /v1/organizations/rate_limits. In the Anthropic Go SDK, anthropic-sdk-go, that request sits in the beta part of the client, and its results arrive as `anthropic.BetaOrganizationRateLimit` items in a `*pagination.PageCursor`. Listing is the single operation offered at the organization level, and the method that performs it is `client.Beta.Organization.RateLimits.List`.

```go
// client is the SDK client and ctx is a context.Context.
// query is an anthropic.BetaOrganizationRateLimitListParams value.
page, err := client.Beta.Organization.RateLimits.List(ctx, query)
// page is *pagination.PageCursor[anthropic.BetaOrganizationRateLimit]
```